**Worked example: two past exams through exam-forecast**

Suppose a law student runs `/law-student:exam-forecast`, a skill in the law-student plugin of Anthropic's claude-for-legal repository, and shares two past exams.

*Intake.* The skill has Claude ask which class is being forecast, how many of this professor's exams are available, whether they come from one course or several, whether any is a take-home, open-book or other variant of the upcoming format, and whether the current syllabus is at hand. The student answers that both exams are from the same course, and one was a take-home.

*Sample size.* Two is fewer than three, so the sample is flagged as thin and pattern inference as weaker. With only 1-2 exams, Claude is to say so explicitly, since a pattern drawn from a single exam is noise.

*Reading each exam.* For both papers Claude records the format (number of questions, length, time limit, open or closed book), the topics tested and their proportions, and the question style, which may be issue-spotter, single-issue deep, policy essay, short-answer MBE-style (Multistate Bar Examination style) or a mix. It also notes fact-pattern density, recurring traps, the policy-versus-doctrine ratio, and unusual structures such as an essay-plus-MBE hybrid or a moot court scenario.

*Comparing them.* Subject weights, question style and pet topics found across most or all exams count as stable. If only the take-home had a policy essay, that essay and the take-home versus in-class differences count as variable.

*Stating the result.* Counts of what the two exams contained can be given confidently. Anything about the coming exam is marked `[UNCERTAIN]` and follows this framing:

> "based on the [N] past exams you shared, [topic] appeared in [M]. Your upcoming exam may emphasize it, or the professor may rotate — use this as a weighting for review time, not a prediction."